**Fastest way to look at a hook I configured in Claude Code?**

Run `/hooks`, pick the hook and press Enter. Claude Code 2.1.286 changed the `/hooks` command to open on one list of your configured hooks, grouped by event. Because of that single list, viewing a hook takes one Enter, where it used to take three. That release also changed list screens, `/hooks` among them, to always line up each row's details in one column after the names.